**My background access check only needs an ID token, not the name or address. Can that refresh ask for less, while the profile screen later gets everything?**

Yes. With signing in with Claude (beta), a refresh request can carry a narrower `scope`, provided that every scope listed is one the person approved. The background check could send:

```
grant_type=refresh_token
refresh_token=<current token>
scope=openid
```

For the profile screen, leave out `scope` entirely. That returns every approved scope that is still on for your app, and it works after a narrower refresh too, so the reduction isn't permanent. A refresh is not a way to add something that the person never approved.

Each refresh replaces the `refresh_token`, so run these two calls one at a time, using the newest token.